**I saw a "marketing" category in Anthropic's cookie list and got curious. What do those cookies do, and are they required?**

They are not required: Anthropic can deliver its Services without Marketing cookies. Their main role is to help Anthropic market its Services more effectively to users whom Anthropic, its service providers and its business partners believe may be interested in using them. Marketing cookies serve two further purposes. They help supply Anthropic with aggregated reporting, and they help it know when marketing content has been shown to you. You can control how and when your personal data is shared or used, for instance by turning on global privacy controls in your browser.